An operations engineer, Farid, moves his team's Zoom note-taking bot from a laptop into a container. The laptop had a speaker and a microphone, the container has neither, and he needs the bot to handle sound anyway.

Docker and other headless environments, meaning those that run without a display, have no audio devices. A Zoom Video SDK for Linux app running there therefore needs a virtual audio speaker and a virtual audio mic. The video-sdk/linux skill of the partner-built Zoom plugin in Anthropic's knowledge-work-plugins repository shows both being assigned on the session context:

```cpp
session_context.virtualAudioSpeaker = new VirtualSpeaker();
session_context.virtualAudioMic = new VirtualMic();
```

Timing matters here: the virtual devices are set before joining the session, so Farid places these two lines ahead of his join call. On Windows and Mac such virtual devices are optional, while headless Linux requires them.